**Q: Will I see what an eval run costs before the single-agent-loop skill spends anything? How many runs does each change take?**

You see the run's size first. Before a paid run that no earlier check-in covered, Anthropic's single-agent-loop skill (anthropics/single-agent-loop-kit) has Claude stop and state how many conversations it involves, an estimate of the tokens, and what that estimate is based on. In practice this stop is the baseline. Later check-ins, after the baseline and after each change, name the next change together with every eval run it needs and their estimates.

A merge or an as-tool change, where a kept subagent is called as a tool, needs one run: the new variant. A fold that produces a skill needs two: the new variant, and a check with and without the skill on that domain's tasks.